# Decision Guide: Choosing a Metrics Object in the Claude Platform's Beta Organization Analytics API

The beta organization Analytics API on the Claude platform splits activity into many objects. The question being asked determines which object is the right one to read.

**If the question is about one user's Claude Code work on a given day,** read `BetaAnalyticsCoreCodeMetrics`, which holds core Claude Code activity metrics for a single user.

**If the question is how many lines of code changed,** the relevant object is `BetaAnalyticsLinesOfCode`. It reports lines added via Claude Code in `added_count` and lines removed in `removed_count`, each as a number.

**If the question is about one user's day in Cowork or Claude Design,** choose by product. `BetaAnalyticsCoworkMetrics` covers Cowork activity, and `BetaAnalyticsDesignMetrics` covers Claude Design activity, both for a single user on a given day.

**If the question is about one user's Office Agent activity,** decide how wide the view should be. To see the day broken out by Office product, use `BetaAnalyticsOfficeMetrics`. To see the same kind of metrics confined to one Office product, use `BetaAnalyticsOfficeProductMetrics`.

**If the question is about a plugin rather than a user, and members had Chat and Cowork unified turned on,** read `BetaAnalyticsPluginChatCoworkUnifiedMetrics`. Chat and Cowork unified is Cowork's features inside claude.ai chat. This object reports how a plugin was used in Cowork sessions, and it covers the use recorded while members had that setting on.